A freelance developer plans to debug yesterday's agent run next week and assumes the record of blocked connections will still be waiting. She runs Claude Managed Agents sessions with the NVIDIA OpenShell demo from anthropics/claude-quickstarts.

OpenShell's network log is a buffer in the memory of the gateway, the local service that creates sandboxes, and it holds 2,000 lines per sandbox. It is gone once the gateway restarts or the sandbox is deleted, and stopping a sandbox drops the last half second. She should read it before either of those happens, or follow OpenShell's logging docs on durable export: https://docs.nvidia.com/openshell/latest/observability/accessing-logs.

One kind of event will never show up there. Filesystem denials are not logged, so a refused write such as `echo hi > /etc/hi.txt`, where the agent sees `Permission denied`, leaves no line in the log.